**Glossary: terms met when using Claude message batches from TypeScript**

**Message batch.** A group of Messages API requests submitted together to the Message Batches API and processed asynchronously. One batch holds up to 100,000 requests or 256 MB, so a batch of large requests can reach the size cap well before the count cap.

**Batch object.** The value produced by `await client.messages.batches.create({ requests })` in the TypeScript SDK, where `client` is `new Anthropic()`. It describes the job and contains none of Claude's replies.

**`id`.** The batch object's identifier. Later calls to `retrieve`, `results` and `cancel` all need it.

**`processing_status`.** The field on the batch object that states the batch's current condition.

**`"ended"`.** The `processing_status` of a completed batch. It doesn't certify that each request worked; an ended batch may include requests that did not succeed.

**`request_counts`.** Tallies carried on the batch. `request_counts.succeeded` and `request_counts.errored` show how many requests landed in each group. To learn what happened to one particular request, read `result.result.type` on its result.

**`"canceling"`.** The `processing_status` on the batch returned by `await client.messages.batches.cancel(messageBatch.id)`. It is spelled with a single l.

**`"canceled"`.** A result type, as opposed to a batch status. Requests that were canceled are listed among the batch's results under this type.

**Async tools.** The wait tool, and the `status` field on a `tool_result`. Requests inside a batch can't use either one. Ordinary tools remain available, as do vision, caching and most other Messages API features.